On a Friday afternoon, the upgrade of a funeral home's obituary-drafting tool finishes without complaint, and Desmond is tempted to deploy straight away. He ran it in Claude Code with the `migrate` subcommand of the `claude-api` skill, the open-source Agent Skill that moves code to a newer Claude model:

```text
/claude-api migrate this project to the latest Claude Opus model
```

A finished run is not a verified release. The skill closes with a checklist of things the developer has to confirm personally. That list typically names integration tests, prompts that control length, and new baselines for cost and rate limits.

For Desmond, this means running his integration suite, reading sample obituaries to see whether the instruction that keeps them short still holds, and recording fresh cost and rate limit figures for the new model.